**What is the Learning Output Style plugin I keep seeing in the claude.com marketplace?**

Learning Output Style is a plugin for Claude Code, listed in the plugin marketplace on claude.com. It gives Claude Code an interactive learning mode, in which Claude asks you for meaningful code contributions when the work reaches a decision point. You write part of the code yourself during the session. The name has a specific origin: the listing says that the plugin "mimics the unshipped Learning output style." So the plugin imitates an output style called Learning, one that the listing describes as unshipped.